# How to put a new Claude Tag federated connection to use

Connecting a gateway, AWS role, Google Cloud identity, or authorization server under **Federated agent access** is only the first part of the job. Claude Tag uses a federated connection, through which it presents a short-lived signed identity token to your system, only where the connection has been applied.

1. **Pick a bundle while connecting.** A bundle holds connections and determines where they apply. Every connect dialog places the new connection in a bundle: either an existing one that you select or one that you create in the dialog.

2. **Give a new bundle somewhere to apply.** If you created the bundle in the connect dialog, it starts out applying nowhere. Open the **Bundles** tab, where it is listed, add places under **Where it applies**, and click **Save changes**. Choosing places from the connector's page is an alternative route.

3. **Find the connector.** Go to `claude.ai/admin-settings/claude-tag` and open the **Claude's connectors** tab under **Claude's access**. The federated connection now shows up there as a connector, and this is where you manage it from.

4. **Confirm you have the right one.** Type the connection's name or its host into the tab's search. On the connector, look at the **Access from** table: the connection has a row there, and the **Credential** column of that row gives its type.

5. **Try it.** In a Slack channel where the connection applies, ask Claude to make a small request, then check Claude's reply and your system's logs.